# Briefing: Qualified Health and the University of Texas System

**The organizations.** The University of Texas System (UT System) ranks among the largest public university systems in the United States, and its health institutions care for patients throughout Texas. Its partner, Qualified Health, is a healthcare-native AI platform. The platform's job is to find people who are eligible for life-saving treatments or better evidence-based management and who would otherwise be missed.

**The model.** Qualified Health built the platform with Claude Sonnet 4.5. The purpose is population-scale identification: helping health systems locate, across all of their patients, those who qualify for proven, evidence-based interventions.

**The scale.** Anthropic's case study on the partnership reports two population figures, and each has its own scope.

| Figure | What it describes |
|---|---|
| 1 million+ patients | The population at The University of Texas Medical Branch (UTMB) now being screened by protocols built on Claude to identify candidates for intervention |
| 2 million patients | The population that Qualified Health and the UT System screen to identify candidates for life-saving interventions |

The first number belongs to a single institution, UTMB. The second is stated for Qualified Health and the UT System together.

**What is planned.** The screening work started in cardiology. Qualified Health and the UT System plan to extend it by the end of 2026 to five more areas:

- primary care
- vascular
- GI
- rheumatology
- neurology

Anthropic's case study presents this expansion as a plan with a target date, while it describes the screening of the populations above as current activity.